A trail-conditions newsletter for hikers is drafted by Claude Opus 5.5, with server tools switched on in the Messages API request. The developer's parser takes one reasoning item off the top of each reply and prints the rest as article text. Some issues lose their first paragraph, and others crash the parser midway.

The reasoning arrives as thinking blocks in the response's `content`, and their number isn't fixed: there can be none, one, or several in a row. They come before `text` and `tool_use` blocks, but with server tools more of them can follow a tool result in the same response. Each block holds either reasoning or one progress update. Sorting by type instead of position fixes both bugs, as this Python does for `content` held as dictionaries:

```python
article = [b["text"] for b in content if b["type"] == "text"]
```

That filter is for printing only. The history keeps `content` whole.